**How to run a case interview practice session in Claude, from upload to review**

1. **Upload the case and state your goal.** Add your practice case study to the conversation with Claude and say what you are aiming for: interview prep, skill development or learning proven frameworks.

2. **Ask for the setup and announce the review in one prompt.** Request that Claude pull the case's data into a spreadsheet model with formulas and frameworks, and that it tell you which questions deserve your focus. In the same message, explain that you will share your recommendation afterward and want it reviewed the way a senior partner would: numbers checked, logic evaluated and specific improvements named.

3. **Do the analysis yourself.** Test scenarios in the model, look for patterns in the data and write a recommendation. In the Claude Academy example of this workflow, Claude invites the user to share the recommendation even if it is rough.

4. **Adjust thinking settings when the recommendation is complex.** If you want thorough feedback, change Claude's thinking settings before you ask, so that Claude thinks longer. The result is deeper analysis of your logic and more nuanced suggestions.

5. **Paste the draft before you finalize it.** A prompt of this shape draws out logical gaps, weak conclusions and missing analysis:

```
Here's my draft recommendation for the restaurant expansion case: [paste your analysis]. Is my logic sound? What assumptions am I making that I haven't tested? What would make this recommendation stronger?
```

In the Claude Academy example, Claude says its senior partner-level feedback will look for five things: analytical rigor, logical structure, data usage, strategic insight and practical implementability.